**Choosing how a Claude Enterprise role signs in to connectors**

Members of a Claude Enterprise custom role can reach connectors in two ways: by signing in to each one with their own account, or automatically through the organization's identity provider with no sign-in of their own. The first method is labeled "Individually" and the second "Managed authorization," which is in beta. An organization that wants one method for some connectors and the other method for the rest selects "Set per connector." These three choices make up the "How members connect" dropdown on the role's Connectors tab.